`client.beta.sessions.resources.update()` lets a Claude Managed Agents (beta) application rotate the `authorization_token` of a mounted GitHub repository while the session is running. That token is the GitHub Personal Access Token supplied with the `github_repository` resource. The call takes the resource's `id`, which is returned at session creation and also by `resources.list()`, plus the session ID and the new token. In TypeScript:

```ts
await client.beta.sessions.resources.update(resource_id, {session_id, authorization_token});
```